**Identity provider migration and temporary sign-out**

An identity provider (IdP) migration, which moves a Claude or Claude Console organization with existing single sign-on from one IdP to another, temporarily signs users out. Administrators should prepare for this in two ways before beginning. They should tell users in advance that the sign-out is coming, and they should schedule the switch for a low-disruption period.